Improving conversions, analyzing sales performance country by country, and informing sprint planning and development priorities were three goals Anthropic used as illustrations in October 2024. Each began with an upload to Claude.ai: full-funnel customer interactions from marketers, global sales data from sales teams, and customer engagement data from product managers, respectively. The examples showed uses of a JavaScript-running feature that built on Claude 3.5 Sonnet's coding and data skills, called the analysis tool.